**Does Claude's Admin API stop me from locking myself out when I replace the IP allowlist, or is that all on me?**

Partly. While the allowlist is on, `POST /v1/organizations/ip_allowlist` (beta) refuses two kinds of write:

- A list that leaves out the address you're calling from returns 400 `ip_allowlist_would_lock_out`. Read `current_ip` in `error.details` and add a range that covers it.
- An empty list returns 400 `ip_allowlist_cannot_remove_last_range`. Keep at least one range, or have the allowlist turned off in settings first, since the API can't turn it off.

The address check covers only the caller. Any other range that you omit is removed, so an accepted write can still block your users and other systems.